**Worked example: retrieval scores for three questions**

The Claude Cookbook RAG (retrieval augmented generation) guide scores retrieval in its Python function `evaluate_retrieval` by comparing links. Each retrieved chunk is identified by its `chunk_link` metadata, falling back to `url` and then to an empty string. The ground truth is the item's `correct_chunks` list.

```python
correct_links = set(item["correct_chunks"])
true_positives = len(set(retrieved_links) & correct_links)
precision = true_positives / len(retrieved_links) if retrieved_links else 0
recall = true_positives / len(correct_links) if correct_links else 0
```

Ranking is scored by a helper that finds the first correct link and inverts its position:

```python
def calculate_mrr(retrieved_links: list[str], correct_links: set[str]) -> float:
    for i, link in enumerate(retrieved_links, 1):
        if link in correct_links:
            return 1 / i
    return 0
```

Suppose letters stand for links.

Question 1 retrieves A, B, C, and the correct set is {B, D}. One link matches, so precision is 1/3 and recall is 1/2. B sits in position 2, which gives a reciprocal rank of 1/2.

Question 2 retrieves E, F, G against {E}. Precision is 1/3, recall is 1, and the reciprocal rank is 1.

Question 3 retrieves H, I, J against {K}. Nothing matches, and all three values are 0.

Averaging gives a precision of 0.2222, a recall of 0.5 and a Mean Reciprocal Rank of 0.5. F1, the harmonic mean of precision and recall, is calculated a single time from those two averages: 2 × (0.2222 × 0.5) / (0.2222 + 0.5), or about 0.3077. Averaging per-question F1 values (0.4, 0.5 and 0) would yield 0.3, a different number from the one `evaluate_retrieval` reports.